**Q: I mostly write backend services with no UI at all. Is the app preview in Claude Desktop's Code tab any use to me, or is it just for web frontends?**

The preview covers both frontend web apps and backend servers. Claude can start a dev server and open it in the Browser pane, the browser built into the Code tab, to verify its changes. With a backend server, Claude can test API endpoints, view server logs, and iterate on the issues it finds. You can ask Claude to preview at any time.

SSH sessions are the exception. There Claude doesn't have the Browser pane's tools, so it can't open your app in the pane or auto-verify its changes.